The Android WebView lifecycle in the Zoom plugin's virtual-agent skill is a seven-step sequence for running Zoom Virtual Agent inside an Android WebView. The plugin is kept in the partner-built folder of Anthropic's knowledge-work-plugins GitHub repository. Its steps run in this order: build the intent, configure the WebView, inject the user context config, inject the bridge script, handle callbacks, route URL actions and handoff payloads, and finally close the view and clean references.